A graduate student in developmental biology has open-chromatin measurements from single cells across several samples. For each region of the genome he mostly cares whether it is open or closed in a given cell, and he asks which model treats the data that way.

PeakVI does. As described in the scvi-tools skill of Anthropic's Bio-Research plugin (knowledge-work-plugins repository), PeakVI is a deep generative model for single-cell ATAC-seq (scATAC-seq) data. It does four things:

- It models binary accessibility, meaning each peak is open or closed.
- It handles batch effects, which matters for his several samples.
- It provides a latent representation that can be used for clustering.
- It enables differential accessibility analysis.

In Python it is part of the scvi-tools package as `scvi.model.PEAKVI`, reached after this import:

```python
import scvi

print(f"scvi-tools version: {scvi.__version__}")
```